In a C# speech-writing assistant, a "polish" button finds Claude's latest draft in the conversation and swaps in the writer's edited text using a `with` expression. Both steps need attention in v13 of the `Anthropic` package (Claude API version `2026-10-21`), where `MessageParam` is a union of role classes.

Finding the draft still goes through `Role`, which now holds a `MessageParamRole`, or a `BetaMessageParamRole` in beta:

```csharp
// v12
if (message.Role.Value() == Role.Assistant) { }

// v13
if (message.Role.Value() == MessageParamRole.Assistant) { }
```

Replacing the text can't be done on the union, whose `Role` and `Content` are readable but can't be set. The `with` expression goes on the class for the role, here `AssistantMessageParam`. `TryPickUser`, `TryPickAssistant`, `TryPickSystem`, `Switch`, and `Match` give the code that class, so `TryPickAssistant` covers the button's case.